The rejection rules for a newly fetched checkpoint of the Access Transparency transparency log (beta, Compliance API) concern required keys, the ones whose signatures the verifier must see on that fetch date. Reject the checkpoint in any of these situations:

- The key set lacks a required key.
- A required key has no signature line, or its signature fails to verify.
- No key is required at all, for example because your verifier supports none of the algorithms.